**`ListAccountRateLimitIncreaseRequests` and `CreateAccountRateLimitIncreaseRequest` in the Console**

`ListAccountRateLimitIncreaseRequests` and `CreateAccountRateLimitIncreaseRequest` govern the **Request higher limits** button on the Claude Console **Rate limits** page for Claude Platform on AWS. The first IAM action authorizes seeing the button, and the second authorizes sending a request. The button additionally requires the Admin Console role. Viewing the limits on that page is different, as it bypasses IAM action checks.